**Team conventions for building Claude batch requests in Java**

These rules cover code that assembles requests for the Claude Message Batches API, which processes many Messages API requests asynchronously as one batch.

**Rule 1. Build message settings with the batch's own type.** `Request.Builder.params(...)` accepts `BatchCreateParams.Request.Params` and nothing else. A helper that returns `MessageCreateParams` cannot feed a batch, so batch helpers declare the batch type as their return value.

**Rule 2. Reuse the familiar builder calls.** `BatchCreateParams.Request.Params.builder()` has the same methods as the `MessageCreateParams` builder: `.model()`, `.maxTokens()`, `.addUserMessage()` and `.addTool()`.

**Rule 3. Derive the custom ID from the record being processed.** Every entry passed to `.addRequest(...)` is a `BatchCreateParams.Request` made of a `.customId(...)` and a `.params(...)`. Results come back in any order, which makes the custom ID the link between an answer and its request. Matching by position is forbidden.

```java
import com.anthropic.models.messages.batches.BatchCreateParams;

BatchCreateParams params = BatchCreateParams.builder()
    .addRequest(BatchCreateParams.Request.builder()
        .customId("chapter-12")
        .params(BatchCreateParams.Request.Params.builder()
            .model("claude-opus-5-6")
            .maxTokens(16000L)
            .addUserMessage("Write three quiz questions about plate tectonics")
            .build())
        .build())
    .build();
```

**Rule 4. Do not treat a builder method as permission.** A batch request can't set `stream`, `speed`, `fallbacks` or `max_tokens: 0`, and that holds even where the builder exposes a method for the setting. Async tools are also unavailable in a batch; the term covers the wait tool and `status` on a `tool_result`.

**Rule 5. Keep the features that do work.** Vision, tools, caching and most other Messages API features are usable inside batch requests, so a prompt that relies on `.addTool()` for a regular tool needs no redesign.